**Q: How did Wordsmith test Claude before picking it, and how large was the gap?**

Wordsmith, which makes AI legal technology for in-house legal teams, chose Claude after a comprehensive evaluation across 40 different use case categories. According to Anthropic's case study of the company, Claude scored approximately 30% better than alternatives in Wordsmith's legal evaluation suite. The case study calls that a massive change because Wordsmith typically saw single-digit improvements. The figure comes from Wordsmith's own test suite, and the case study names neither the Claude model version tested nor the alternatives it was compared with.